From the environment where it runs code, Claude can save a file to a claude.ai project or write a project document, and the two are treated differently. The saved file, a spreadsheet for instance, is subject to an allow or deny decision by the organization's AI security server. That coverage stops short of the project document. The feature involved is the file check in Inference hooks, which is in beta for Claude Enterprise organizations.